Bearer-token calls from a wedding-planning agent worked fine until the developer added a venue database that wants its key in an `X-Venue-Key` header. He set the header list to that single name, and the older integrations stopped receiving their credentials.

On self-hosted Claude Managed Agents, the egress gateway (the proxy that carries sandbox requests to public hosts) can put a credential's value only in the request headers named by `egress.swap_header_names`. The default is `Authorization`. A custom list doesn't extend that default. It replaces it, so his one-item list removed `Authorization`.

The repair is to list both names, `Authorization` and `X-Venue-Key`. The setting's environment variable is `CMA_EGRESS__SWAP_HEADER_NAMES`. Like the other gateway settings, it can be present only with `egress.gateway_enabled: true`, and otherwise the server doesn't start.